Users who reach a limit in a third-party (3P) Claude Desktop deployment can be pointed to a page that their organization runs for requesting more; the administrator supplies that link in `usageLimitRequestUrl`. Where the deployment doesn't use the Enterprise Admin Console, the administrator can also tell users which person or team to turn to for help, through `organizationHelpContact`. Both came with v20.24353.0 on 2027-01-05, and every device needs the update before either key is placed in a device profile.